Mei has just joined a team that maintains an iPad app for remote design reviews. She can see where the app sends commands to Zoom's video library, but she can't tell how news from the library is supposed to come back.

The Zoom plugin for Claude, a partner-built plugin in anthropics/knowledge-work-plugins, describes this return path in its recommended architecture for the Zoom Video SDK on iOS. The Session Store / Coordinator, the layer between the SwiftUI or UIKit interface and the SDK, calls the SDK. The SDK emits SDK delegate callbacks, which are its way of reporting back to the app, and those callbacks flow into the Session Store / Coordinator.

Together these links form a loop: store to SDK, SDK to delegate callbacks, callbacks back to the store. In an app built this way, Mei should find the callbacks feeding the same store that issues the calls.